**What features do customers get from BlueFlame AI's platform?**

Anthropic's case study of BlueFlame AI lists five things that the Claude-powered platform provides to investment teams. It processes deal room documents automatically, and it compares hundreds of companies simultaneously. Across a whole portfolio, it extracts and analyzes KPIs (key performance indicators). It also generates tailored investment insights and offers comprehensive automation of due diligence. Together these let small teams perform analysis that was previously impossible without large technical departments.